Staff at a community theater want to ask a chat window to find free rehearsal rooms. The room actions already exist as tools on a local Model Context Protocol (MCP) server, and the developer has started copying each definition by hand into a list for Claude.

`mcpTools()` in the Anthropic TypeScript SDK does that conversion. It needs two arguments: the tool list from `mcpClient.listTools()` and the connected MCP client itself. Its return value becomes the `tools` field of the beta `toolRunner()` method, which passes the model's inputs to the right tool and sends each result back to the model.

```typescript
import { mcpTools } from "@anthropic-ai/sdk/helpers/beta/mcp";

const { tools } = await mcpClient.listTools();
const finalMessage = await anthropic.beta.messages.toolRunner({
  model: "claude-opus-5-6",
  max_tokens: 1024,
  messages: [{ role: "user", content: "Which rooms are free on Friday?" }],
  tools: mcpTools(tools, mcpClient)
});
console.log(finalMessage.content);
```

Here `mcpClient` is a `Client` from `@modelcontextprotocol/sdk`.